The runbook that a car-rental firm wrote for itself audits every private link to Claude at each stage of an incident, so the same broken link gets inspected again and again and people lose their place.

For MCP tunnels in Claude Enterprise, the compromise response is narrower. The tunnel check, in which an engineer's list of expected certificate authorities is compared with the tunnel's certificates and each token is examined, runs when a step of the response sends you to it. For example, the archive step calls for it when an Owner's account could also be compromised. Once the check is finished, return to the very step that called for it and continue from there.

A tunnel that has already failed the check needs no second one, so the firm can delete those repeat inspections.